**Q: My fold held up. As I read the single-agent-loop-kit, deleting the old subagent afterwards doesn't call for another eval run. Do I have that right?**

Yes. In the fold step of Anthropic's single-agent-loop-kit, where a subagent is replaced by a skill and tools in the main agent, the subagent's route leaves the router when the fold is wired in. Deleting the subagent and its prompt later removes only code that no model could reach, so no new run is needed. The timing matters, though. The agent running the kit only recommends an outcome, and the person makes the call. When a fold holds, the agent recommends keeping it, and the deletion happens once the person agrees.